**Q: My Linux box doesn't have Homebrew and I'd rather not add it just to publish one server to the MCP Registry. Can I grab `mcp-publisher` directly?**

Yes. A pre-built binary is available, and the same one-liner works on macOS and Linux:

```bash
curl -L "https://github.com/modelcontextprotocol/registry/releases/latest/download/mcp-publisher_$(uname -s | tr '[:upper:]' '[:lower:]')_$(uname -m | sed 's/x86_64/amd64/;s/aarch64/arm64/').tar.gz" | tar xz mcp-publisher && sudo mv mcp-publisher /usr/local/bin/
```

The archive name is assembled from your machine: `uname -s` is lowercased for the operating system, and `uname -m` supplies the architecture, with `x86_64` rewritten to `amd64` and `aarch64` to `arm64`. The command pulls the latest release, extracts the `mcp-publisher` binary, and uses `sudo` to move it into `/usr/local/bin/`. Check the result with `mcp-publisher --help`. The MCP Registry that the tool publishes to is currently in preview.